eSentire, a managed detection and response provider, keeps senior analysts in the loop on its Claude-powered investigations. Anthropic's case study says these analysts review and act on every critical finding, which supplies a trust layer that automation alone doesn't provide. The AI analyzes every signal in depth, and that frees the human team to concentrate on the judgment calls of customer engagement, containment decisions, and remediation strategy.